**Does `oversized_image` switch off all image preprocessing, or lift the size cap?**

*My reading was that `"error"` means Claude gets untouched bytes, and `"downsize"` means that I can upload anything, even a 10,000 px scan.*

Neither reading is right. The setting, found in an image block's `transformations` field in the Claude Messages API, chooses between automatic resizing and rejection for an oversized image. Padding, which throws away no content, still happens, and so do format conversion and orientation correction.

The hard limits are enforced separately with their own rejections: 8,000 px on the longest side, plus a tighter per-image limit for requests with many images. No value of `oversized_image` gets an image around them, so the 10,000 px scan fails either way.